# A Tour of the Claude Skills Cookbook Directory

The Claude Skills Cookbook, Anthropic's guide to giving Claude task-specific packages of instructions, code and resources, arrives as one folder of a larger repository. Running `git clone https://github.com/anthropics/claude-cookbooks.git` and then `cd claude-cookbooks/skills` puts you at its root.

**The top-level files** drive the setup. After the recommended virtual environment is created with `python -m venv venv` and activated with `source venv/bin/activate` (`venv\Scripts\activate` on Windows), `pip install -r requirements.txt` installs the Python dependencies. The template `.env.example` is copied to `.env`, where you add `ANTHROPIC_API_KEY`. The command `jupyter notebook` then starts Jupyter.

**`notebooks/`** holds three Jupyter notebooks. The middle one, `02_skills_financial_applications.ipynb`, is titled "Financial Applications." It covers dashboards with charts and pivot tables, portfolio analysis and investment reporting, token optimization strategies, and cross-format workflows that go CSV → Excel → PowerPoint → PDF.

**`sample_data/`** contains the financial datasets:

| File | Contents |
|---|---|
| `financial_statements.csv` | Quarterly P&L, balance sheet and cash flow data |
| `portfolio_holdings.json` | Investment portfolio with performance metrics |
| `budget_template.csv` | Department budget with variance analysis |
| `quarterly_metrics.json` | KPIs and operational metrics |

**`custom_skills/`** is for your own skills and is divided into `financial_analyzer/`, `brand_guidelines/` and `report_generator/`.

**`outputs/`** is the destination for generated files, and **`docs/`** holds documentation.